Zero data retention (ZDR) status for Claude OpenTelemetry export is "eligible," with restrictions that apply to Covered Models. A span has the same ZDR eligibility as the feature that produces it. HIPAA organizations can export metadata. SDK spans go directly from your environment to your exporter. After delivery, the data is held outside Anthropic by the service that you chose, under that service's retention and access controls.